The tests for an online shop's chat assistant all came back fine, but once it launched the shop's engineer began receiving complaints about its answers. He wants to understand how both can be true.

Anthropic's eval-audit-and-sweep skill, part of the "Picking the Right Model" workshop materials, names this in its audit checklist as a very common failure mode: an eval that measures a different setup from the one being shipped. The eval says "fine" and production says otherwise.

The checklist tells Claude to compare the eval against what actually runs in production and to diff the two explicitly. The items to compare are the system prompt, the tool definitions, the model version, the temperature and any scaffolding, meaning the supporting code around the model. For this engineer, a mismatch in any of them would mean the tests measured something other than what his customers met.